**Code review: an MCP toolset added by system message (Claude Messages API, beta)**

The change under review makes a calendar server's tools available partway through a conversation using the MCP connector, which links Claude to remote MCP servers. The author's first draft copied the server's URL and token into the `tool_addition` block, the content block that introduces a tool from a system message.

**Comment 1: move the connection details.** A `tool_addition` block identifies its server by `mcp_server_name` alone and carries neither URL nor token. Those belong in an `mcp_servers` entry:

```json
{
  "type": "url",
  "url": "https://mcp.example.com/calendar",
  "name": "calendar",
  "authorization_token": "YOUR_TOKEN"
}
```

**Comment 2: drop the edit to `tools`.** The draft also inserted the toolset into the `tools` array. That is unnecessary, since appending this message to `messages` is what makes the server's tools available from that position:

```json
{
  "role": "system",
  "content": [
    {
      "type": "tool_addition",
      "tool": {
        "type": "tool_definition",
        "definition": { "type": "mcp_toolset", "mcp_server_name": "calendar" }
      }
    }
  ]
}
```

**Comment 3: reuse the existing toolset object.** The author asked whether a special schema applies inside `definition`. It does not. The `mcp_toolset` there is identical to one declared in `tools`, so `default_config` and `configs` can come along if the toolset uses them.

**Comment 4: fix the parser.** The draft reads `content[0]` as the answer. For each server whose tools the API fetched, an `mcp_tool_listing` block (fields `mcp_server_name` and `tools`) comes first in the response. Inspect `type` on every block.